**Does archiving a Managed Agents session remove its transcript?**

I've been archiving finished Claude Managed Agents sessions, thinking that clears their history. Now I want to really clean up but keep a log. What's the right way?

**Answer:** Archiving doesn't clear anything from the history: an archived session keeps it. Claude Managed Agents (beta) retains session history until you delete the session.

For your cleanup, work in this order:

1. Use the events API to copy the session's events into your own logs.
2. Delete the session.

The copy has to come first if you want to keep the events. Your cleanup job should also account for status, because a session that is `running` cannot be deleted.